A developer builds an agent on the Claude API that produces warehouse stock reports. In early tests it failed because the grader looked for `stock.csv` and the prompt never named a file. He overcorrected and rewrote each prompt as twelve numbered steps. Now every run passes and he learns nothing.

He has hit both ways an eval case's specification can fail. A case is under-specified when a required output, filename or format is left unstated. It is over-specified when the prompt is a step-by-step recipe that leaves nothing for the model to decide.

When reading a sample of cases closely, check for both. For the stock agent, the prompt should state that the result goes in `stock.csv` and in which format, and it should leave the choice of how to build the report to the model.